**Stop or wait: retiring a session with a paused run**

Retiring a session that holds a paused workflow run gives you two choices in Claude Managed Agents (beta). You can let the run's lifetime pass, which is the only way a paused run ends unaided, or you can ask the agent to stop it. The same choice applies to every open run, each being an execution of an agent-written, multi-agent program. With all of them ended and the session `idle`, send the archive or delete request.